**How do I get Claude Opus 4.6 to edit freely but pause before anything it can't take back?**

Put the distinction in your prompt. Left unguided, Claude Opus 4.6 might delete files, force-push, or post to external services, all actions that are difficult to reverse or that touch shared systems. This opening paragraph sets the rule:

```text
Consider the reversibility and potential impact of your actions. You are encouraged to
take local, reversible actions like editing files or running tests, but for actions that
are hard to reverse, affect shared systems, or could be destructive, ask the user before
proceeding.
```

File edits and test runs stay encouraged, while destructive, hard-to-reverse, or shared-system actions need the user's confirmation first.